**Terse question: I have a verifier for every output. Cheapest way to use it with Claude?**

Make two passes. Run every task at `low` effort, send the outputs through your verifier, and re-run only the failures at `high` effort. Effort is a setting you choose per request that exchanges cost for intelligence, and this pattern reserves the expensive setting for tasks that `low` didn't solve.

In Anthropic's tests, it cost about 40% less than running everything at `high`, with the same pass rate. Treat that as directional, because it comes from internal measurements and isn't a guarantee. The pattern depends on being able to check outputs, through tests or a verifier; without a check, you can't tell which tasks to re-run.